Ten minutes before sending a revenue figure to his director, a finance associate notices a line under the analytics agent's reply: "raw table, freshness unknown". Should he send it anyway? According to Anthropic's data team, a footer with that wording is a signal to verify the answer before forwarding it upstream. The line is a provenance footer, which Anthropic's internal Claude analytics agent adds to every response to show the source tier, the data's freshness and the model's owner. Raw table is the last of the three tiers, after the semantic layer and curated references. The team's June 2026 article describes the footer as one of its few mitigations for silent failures, where a wrong answer looks plausible and gets used without objection. The associate should check the figure first.